**Q: I assume the context part of Anthropic and Andela's connectors webinar is only a lecture on why context is useful, with nothing to actually see. Is that right?**

No, it was planned as a side-by-side comparison. In "Connectors: put Claude to work in the tools you use every day," scheduled for December 18, 2026, the topic "Why context matters" was set to show one request answered two ways: with access to the user's work and without it. The session was also set to explain why the difference between those answers changes what the user can trust. Connectors are what supply that access, by linking Claude to the email, calendar, files and chat a person already uses.